An organization can provision many claude.ai connectors, the MCP (Model Context Protocol) servers that Claude Code receives from a claude.ai account. To keep the `/mcp` panel from filling up, Claude Code collapses the ones you have never signed in to. Past sign-in is what counts: a connector you used before stays listed even if it needs you to authenticate again. The collapsed ones are found by selecting the last row of the claude.ai section, labeled `Show unused connectors`.